**A student who keeps getting the wrong page**

Lucas uploads a textbook PDF to Claude and asks for an explanation of the proof on page 52. The reply covers different material. The book opens with twelve pages of cover, contents and preface, so the page with "52" printed in its footer is the 64th page of the file.

When pointing Claude to a specific page in an uploaded PDF, the number to give is the one the PDF viewer displays. The number printed on the document itself is the one to avoid.

Lucas should scroll to the proof, read the page number shown by his viewer, which is 64 in this case, and ask Claude about page 64. The same habit applies to any PDF whose printed numbering differs from the viewer's count.